An internal admin tool at a retail chain shows "Bad request" whenever registering a bucket with Anthropic fails. Its developer, Jonas, wants to handle each cause separately and needs to know which codes can sit behind a 400.

The tool uses the Claude API's Create External Storage endpoint (`POST /v1/organizations/external_storage`), which registers a bucket in the organization's own cloud account. It is in beta and requires `efs-2026-10-01` in the `anthropic-beta` header. Six endpoint-specific codes come with HTTP status 400, each given in `error.details.error_code`:

- `access_transparency_required`
- `grant_required`
- `organization_not_eligible`
- `provider_not_allowed`
- `unsupported_region`
- `user_profile_not_found`

Jonas switches on that field rather than on the status. He adds a default case too, because the endpoint has codes under 403, 409 and 503 and can also return the general HTTP errors.